Listing versions and permanently deleting them, in `media/` and `safeguards-data/media/` only, is the entire scope of one Anthropic role on a customer-held Enterprise Frontier Safeguards (EFS) S3 bucket. It holds `s3:ListBucketVersions` and `s3:DeleteObjectVersion` for those two folders, with no grant to read or write objects and no KMS grant. Anthropic's media purge runs through it. The CloudFormation template calls the resource `MediaErasureRole` and names the role `anthropic-efs-${RoleDigest}-media-erasure`, in which RoleDigest is the 20-character value belonging to the stack.